`created_at.gte` sets the earliest creation time for results from the Compliance API remote session list, which is open to Claude Enterprise organizations. The value uses RFC 3339 format. This cURL request sends the Compliance Access Key and the API version as headers, URL-encodes the query parameters, and asks for up to 100 sessions created on or after June 1, 2026:

```bash
curl --fail-with-body -sS -G \
  "https://api.anthropic.com/v1/compliance/apps/sessions/remote" \
  -H "x-api-key: $ANTHROPIC_COMPLIANCE_ACCESS_KEY" \
  -H "anthropic-version: 2026-10-21" \
  --data-urlencode "created_at.gte=2026-06-01T00:00:00Z" \
  --data-urlencode "limit=100"
```